**I work in HR, and honestly half my week goes to digging through email threads to see who signed off on what. Would something like Base44 help with that, and for which processes?**

HR and people operations is one of the uses named in the Claude Marketplace listing for Base44, an app-building platform powered by Claude. The listing points to three processes that tend to run on email chains: onboarding, performance reviews and time-off approvals. With Base44, it says, those chains can be replaced by structured workflows. HR then runs the full process in one place, from request to completion. A time-off approval, for example, would be handled in an internal app that your team builds itself, with no developer required.